**From nightly polling to notifications**

A developer at a software reseller runs a nightly Go job that re-reads every end-customer record to spot status changes. She would prefer to be notified.

User Profiles and organization webhook endpoints in the Anthropic Go SDK fit this. A webhook endpoint is an address that receives events. User Profiles became generally available in 1.83.0 (2026-10-20). Version 1.84.0 (2026-10-20) added org webhook endpoints and user profile enforcement events, and 2.1.0 (2026-10-21) added enforcement status, actions and a filter to user profiles. Version 2.4.0 (2026-10-26) added `user_profile_id` to External Keys and Workspaces. Version 2.8.0 (2026-11-09) added the `user_profile.program_status_updated` webhook event, which organization webhook endpoints accept.

On 2.8.0 or later she can set up an organization webhook endpoint for the enforcement events and `user_profile.program_status_updated`, and use the enforcement filter when she still needs a list.